# Questions and answers: Claude Code in a repository full of symlinks

**If Claude points Grep or Glob at a symlinked folder, which directory gets searched?**
The directory that the `path` argument resolves to. Claude Code also applies `Read` deny rules to that resolved directory.

**Can Claude edit a file that is a symlink?**
Not through that path with the Edit or Write tool. When the requested path is itself a symlink, both tools refuse and direct Claude to the link's target. Writes can still travel through a link in two cases: a parent directory on the way to the file is a symlink, or a Bash or PowerShell command performs the write.

**I `@`-mentioned a linked file and saw the line below. What does it mean?**

```text
Referenced <path> (not read: could not be examined)
```

Claude Code couldn't establish where the path goes, for instance because its symlinks loop back on themselves. Claude is instructed to read the path with its file tools. That attempt can work if the only problem was that Claude Code ran out of time. If the symlinks don't resolve, the read is refused too, and your options are to fix the link on disk or to mention the file by a path that resolves.

**Why would an attachment be dropped when I have no deny rule for it?**
The setting `permissions.blockReadsOutsideWorkingDirectories` or a `--restricted` session may be responsible. With either in effect, Claude Code leaves out `@`-mentions, pasted images, changed files that it would re-read, and IDE context when they come from a path where that setting or flag refuses Claude's file reads.